**`scope` in token responses and refresh requests**

`scope` plays two roles in signing in with Claude, a Beta Service. In a token response, it lists the scopes that were granted. In a refresh request, it can ask for a narrower set, limited to scopes that the person approved. A refresh sent without `scope` receives every approved scope that is still turned on for the app, and an earlier narrower refresh doesn't prevent this.